Checking whether conversion tracking is set up correctly can involve several systems: ad channels such as Google, Meta and LinkedIn, along with Google Analytics 4 (GA4), Tag Manager and the Meta Pixel. An audit and a grade of tracking across those and other channels comes from a skill in Adspirer's Claude plugin, Adspirer Marketing Analytics. That skill is `adspirer-analytics-conversion-tracking`.